# Four Misconceptions About `subject_prefix` in AWS Federation Rules

Workload Identity Federation (WIF) lets an AWS workload trade a signed identity token for a Claude API access token. A federation rule's `match` block decides which tokens qualify, and its `subject_prefix` field is easy to misread.

**"The field is called a prefix, so it always matches prefixes."** The trailing `*` is what turns the value into a prefix match. Leave it off to pin one identity: `arn:aws:iam::<account>:role/<role-name>` for an IAM role, or `system:serviceaccount:<namespace>:<name>` for an EKS pod's Kubernetes service account.

**"A wildcard inside my own account is harmless."** The value `arn:aws:iam::123456789012:role/*` accepts every IAM role in that account. Anyone who can assume any one of those roles can then obtain a federated Anthropic token. Keep the `match` block as narrow as the workload permits.

**"One namespace is one workload, so a namespace wildcard is fine."** `system:serviceaccount:inference:*` admits each Kubernetes service account in the `inference` namespace. Choose it only if all of them should map to the same Anthropic service account. Otherwise write the full name, such as `system:serviceaccount:inference:inference-worker`.

**"The subject is the only identity check available."** A rule can also carry a CEL `condition`. Use it to match the `aws_account` field of the token's `https://sts.amazonaws.com/` claim against your account ID. This gives a second check that still applies when someone misconfigures the prefix.